**Does my `spawn-runner` hook really need input validation?**

*The hook only starts self-hosted Claude Code runners for our orchestrator. I paste the values it gets straight into a Job manifest, and it has worked so far.*

Add the validation. When you set runners up behind the self-hosted Agent Proxy (in public beta), the `spawn-runner` hook, which the orchestrator calls to start each on-demand runner, should check the shape of every value that it writes into a manifest or into a command. That covers each value, whichever of the two places it ends up in.

Handle a failure in two ways. First, have the hook print a fixed message. Second, keep the failure retryable, so a failed check doesn't become final.